**Design note: getting attributable results from a limited number of Claude API passes**

Anyone tuning the latency of a Claude API workload faces more possible setups than an eval budget can cover. Running each lever (a candidate change) against all the others in a full cross is out of reach on any real eval, so the measured search spends its runs in stages, one workload at a time. Three design choices shape how those runs are used.

**Comparisons happen inside a pass.** A pass, also called a run, takes a set of configurations (each a particular model, effort level and thinking setting) and executes them on identical tasks, interleaved. The baseline, which is the setup in use today, is never left out. When a pass spans the entire eval apart from any tasks set aside, it is a full pass.

**Changes go in singly, then in sets.** After caching has been measured and model, effort and thinking have been swept, every other change gets one measurement alone. Sets of changes switched on together, known as combinations, come next, and they are applied to the best configurations and not to the whole sweep. With six remaining changes, that means six individual measurements followed by selected combinations, where a full cross of six on/off changes would need 64 setups for each configuration.

**Changes come out singly at the end.** A winning setup may hold several kept changes, and its overall gain does not say which of them contributed what. Once the results are chosen, the search removes each kept change one time. The difference that each removal makes is that change's share of the improvement.